Lucía, who teaches a student robotics club, let Claude Code draft its own notes about the club's codebase. The draft is longer than she expected, and she cannot tell which lines are useful or whether Claude acts on them.

What she has is a CLAUDE.md file generated by the `/init` command, the Markdown file that Claude Code reads automatically at each session start. A short routine refines and tests it. First she reads what Claude wrote and cuts every line she would not bother telling a new teammate. Next she adds one correction that she finds herself repeating to Claude. Finally she starts a new session and asks for something that correction covers. Whether Claude follows the rule in that new session is the check.